Before a family's annual review, a paraplanner needs to know how their estate is organized, which documents have actually been signed, and what last year's taxes looked like. She wants to know whether one prepared brief would cover all of it and where the information would come from. The estate-and-tax-brief skill in Anthropic's Claude for Financial Advisors plugin takes it from the estate platform Wealth.com. From there it pulls the estate plan, meaning the structure, the signed status of each document and the balance sheet. It also pulls the prior-year tax look-back and that year's tax constants. The skill treats these as two reads of the same platform, one for the estate plan and one for the tax look-back. The plan is then cross-checked against account titling and beneficiaries held in other systems.